Two companies merge their field-service apps. One of them has an archive of technician troubleshooting chats with Claude Haiku 5.5, stored as complete message histories. The lead developer plans to load those histories into the other company's app, which calls the Claude API through its own, unrelated account, so that technicians can resume old jobs.

The plan runs into a limit on thinking blocks. These are the content blocks of type `thinking` that Claude Haiku 5.5 can return at the start of a response, and because adaptive thinking is on by default, the archive may contain them even if no request mentioned thinking. A thinking block from Claude Haiku 5.5 works only in the account that produced it or in an account linked to that one. An unrelated account is neither.

The developer should send each archived conversation back through the account where it was produced.